An account manager at a firm that keeps crypto books gets an email from a client who wants to see April's spam transactions on Ethereum. She would rather send a clickable view than explain which boxes to tick.

The tres-ledger-link skill handles this. It belongs to the TRES Finance plugin for Claude Code, kept in the anthropics/claude-plugins-community GitHub repository. The skill builds a TRES Finance dashboard URL that opens the ledger's Transactions tab with a precise filter set already applied: date range, wallets, assets, tags, status, amount and more. The link can be shared with a customer or reused. It is meant for requests such as a "ledger link", "dashboard link", "filter URL", or sending a customer a link to a filtered view. The skill's own example for her case looks like this:

```
https://<subdomain>.tres.finance/ledger?fromDate=2026-04-01&toDate=2026-04-30&dateType=Custom%20date&platforms=ethereum&activities=SPAM&showSpam=true
```